**Before I override it with `--beta`, how do I see the default?**

*I'm considering a different schema version for a beta resource in `ant`, but I want to record what the CLI is opting into today.*

Run the command with `--debug` and without `--beta`. Commands under the `beta:` prefix of the `ant` CLI attach the appropriate `anthropic-beta` header for their resource automatically, and the trace on stderr reveals which value was chosen. Listing agents is one example:

```bash
ant --debug beta:agents list
```

```text
Anthropic-Beta: managed-agents-2026-04-01
```

That value is for the agents listing, so trace your own command if you work with another beta resource. Reserve `--beta <header>` for overriding the default, and repeat the trace afterward to check the header that goes out.